A list of your documents appears on screen when you click "Add from Google Drive" in Claude's official chat interface. The application retrieves that list and shows it so that the interface has something to present. Data fetched under the app's control for the benefit of the UI is the pattern that the Model Context Protocol (MCP) calls a resource, which makes this option an illustration of that primitive.